The volunteer coordinator at a community garden wants a small job that runs on a schedule to handle the weekly watering rota. Her worry is simple: if she builds it while chatting with Claude, does it stop once she closes the chat?

The Server4Agent plugin in the Claude marketplace includes a component named server4agent whose description addresses that question. It reads: "Build and host web pages, sites, apps, APIs, bots and scheduled jobs at a live URL on a persistent server that keeps them running after the conversation ends."

Scheduled jobs are one of the six project types named there, so her rota job fits. By the listing's account, the job is hosted on a persistent server, and that server keeps it running once the conversation is over. She would add the plugin through the "Add to Claude" link on its marketplace page.